`order_by` and `order` are the two optional query parameters that sort results on the Claude API's beta endpoint `GET /v1/user_profiles`. `order_by` picks the field, either `created_at` (the default) or `name`. `order` picks the direction applied to that field, either `asc` or `desc`, and defaults to `desc`. With neither set, profiles come newest first. This request sorts by name in ascending order:

```
GET /v1/user_profiles?order_by=name&order=asc
```